# Briefing: events, totals and cost in the Zoom plugin's billing guide

**Subject.** The partner-built Zoom plugin in anthropics/knowledge-work-plugins contains the guide "Minutes Calculation for Billing", with sample code for tracking Meeting SDK and Video SDK usage.

**Meeting SDK events.** Webhook-based tracking runs through one Express route:

```javascript
app.post('/meeting-webhook', express.json(), (req, res) => {
  const { event, payload } = req.body;
```

A `switch` on `event` covers four cases: `meeting.started`, `meeting.ended`, `meeting.participant_joined` and `meeting.participant_left`. Each passes `payload` to its own handler, and the route finishes with `res.status(200).send()`.

**Video SDK totals.** The Video SDK unit is the participant-minute; a 30-minute session with 4 participants counts as 120. `getYTDUsage()` builds the year-to-date (YTD) picture by calling the helper `calculateMonthlyUsage(year, month)` for January through the current month, resolving the calls in parallel with `Promise.all`, and summing sessions and participant-minutes. It returns a monthly breakdown, growth rates, the average monthly usage and these totals:

```javascript
ytdTotals: {
  totalSessions: ytdTotals.totalSessions,
  totalParticipantMinutes: Math.round(ytdTotals.totalParticipantMinutes),
  estimatedCost: estimateMonthlyCost(ytdTotals.totalParticipantMinutes)
},
```

**Cost method.** `estimateMonthlyCost(participantMinutes)` walks through graduated price tiers, each with an `upTo` limit and a `pricePerMinute`. A tier bills only the minutes that fall within it, and the loop ends once none remain:

```javascript
const tierMinutes = Math.min(remaining, tier.upTo - previousLimit);
if (tierMinutes <= 0) break;
```

The result is expressed in US dollars, rounded to two decimals:

```javascript
return {
  participantMinutes,
  estimatedCost: Math.round(totalCost * 100) / 100,
  currency: 'USD'
};
```

**Caution.** The guide marks its tier rates as examples and says to check current Zoom pricing.